**I'm an Admin on our Team plan. How do I switch us from the old Claude in Slack to Claude Tag?**

You'll need someone with a higher role. Moving from the earlier Claude in Slack to Claude Tag happens when the organization's Primary Owner or an Owner opts the organization in. The same restriction covers setup: only a Primary Owner or Owner can configure Claude Tag's access and pick its channels, and the Admin role can't do it. Ask one of them to opt in and handle setup. Once a channel is ready, individual teammates don't have to configure anything. Claude Tag is in beta and is offered on Team and Enterprise plans.